Safety Cases resources are the one exception to wildcard reads on Claude Platform on AWS. The AWS managed policies `AnthropicReadOnlyAccess`, `AnthropicInferenceAccess` and `AnthropicLimitedAccess` each include `Get*` and `List*`, and a principal with any of them can read every API resource except those under Safety Cases. If that scope is wider than a principal should have, replace the managed policy with a custom IAM policy that lists only the actions the principal needs.